**No log line after the tool call?**

A member asked Claude to use a tool through your Claude Enterprise MCP tunnel, yet the proxy shows nothing for that call. Treat this as a failure and trace where the request stopped; the same goes for an unexpected response code. Success looks different: a line from the time of the request with `200` or `202`. Don't be misled by a `401` from before the member signed in, which is expected. These codes come from `status` on the `request completed` lines of `mcp-proxy`.